`anthropic.files.upload` in the Anthropic Ruby SDK takes a `file:` parameter, which, like other file upload parameters, accepts raw contents, a `Pathname` instance or a `StringIO`, among other forms. A `Pathname` sends the file name and avoids paging a large file into memory. The call returns file metadata that includes an `id`.

```ruby
anthropic = Anthropic::Client.new
require "pathname"

file_metadata = anthropic.files.upload(file: Pathname("/path/to/file"))

# Raw contents also work:
file_metadata = anthropic.files.upload(file: File.read("/path/to/file"))

puts(file_metadata.id)
```